Claude Models on Google Cloud comes in two forms, Anthropic managed and Google managed, and the Claude memory tool is Available on both. The memory tool gives Claude a directory of files for storing information and retrieving it in later conversations. On either form it is used through the Messages API and supports all models. Who manages the Google Cloud offering makes no difference to that support.